A developer building an assistant for an enterprise resource planning system generates one tool per backend operation, about 300 in all. He wants every tool call to match its input schema and asks how many such tools one request can carry.

The Claude API feature for this is strict tool use, turned on by setting `strict: true` on a tool. It shares the schema limitations of structured outputs. A single explicit complexity limit exists: each request may hold 256 tools with `strict: true`. Some rules and limits differ on Claude 5.5 and earlier models, so he shouldn't assume this is the whole picture there.

His 300 tools are over the limit, so he sends only the ones relevant to each request. Staying within 256 doesn't guarantee success, because internal limits on the size of the compiled schemas also apply.